**Can a crashed tool's result be skipped when replying to Claude?**

No. Even when a client tool throws an exception, the reply to Claude still has to account for that call. Count the `tool_use` blocks (Claude's tool requests) in the assistant content, and the answering `user` message in the Claude API request needs exactly that many results, each tied to one request. A response asking for three weather lookups is answered with three blocks whether all, some or none of the lookups succeeded. Each of those answers is a `tool_result` block.